Legacy naming still appears in the message handler constants of the Zoom Virtual Agent iOS sample code, so anyone reading those samples will meet constants named in the older way. The observation is recorded in the iOS reference map for the Virtual Agent skill, which ships in the Zoom plugin, a partner-built Claude plugin hosted in the anthropics/knowledge-work-plugins repository on GitHub.